**Worked example: what size does a standard-tier Claude model see?**

Claude models other than Claude 4.7 and later use the standard image tier in the Claude API: a long edge of at most 1568 px and at most 1568 visual tokens. An image costs `ceil(width / 28) * ceil(height / 28)` visual tokens. Anything oversized is reduced to the largest size that keeps the aspect ratio and satisfies both limits. Two cases show why the result must be computed.

*Case 1: a 1920x1080 screenshot.* The width exceeds 1568, so a resize is certain. Scaling to the edge limit suggests 1568x882. Check its cost: 56 * 32 = 1792 tokens, which is over 1568. The size Claude uses is 1456x819, at 52 * 30 = 1560 tokens.

*Case 2: a 1075x1520 scan.* Both sides are under 1568, so an edge-only check would predict no resize. The cost is 39 * 55 = 2145 tokens, however, and the scan becomes 924x1307, which costs 33 * 47 = 1551 tokens.

In both cases the token limit decided the outcome, as it does for most photos and screenshots.

*Mapping a point back.* Suppose the model returns (728, 400) for the screenshot. First clamp x to the resized width 1456 and y to the resized height 819; this point is already inside. Then apply `x_original = x * original_width / resized_width` and the same formula for y:

- x: 728 * 1920 / 1456 = 960
- y: 400 * 1080 / 819, or about 527.5

These figures are valid only when the model called was on the standard tier. Using the wrong tier's limits shifts every coordinate without raising any error.